A change to the `budget` of a Claude Managed Agents scheduled deployment (beta) takes effect from the next fired session. The budget is a spending cap that gets copied onto each session when the cron schedule fires. Sessions that are already running therefore keep the cap they were created with. Altering the cap of one of those sessions requires that session's own update.